A web front end shows live text from a Claude Managed Agents (beta) session, while a second reader attached to that session logs only buffered events such as `agent.message` and never sees `event_start` or `event_delta`. One explanation is that just the front end's connection asked for previews. Opting in is not remembered by the session, so every connection that wants previews has to include the `event_deltas[]` query parameter on its own stream request.